# Design Note: How the Skills Over MCP Working Group Measures Success

**Context.** The Skills Over MCP Working Group defines how agent skills, which are rich, structured instructions for agent workflows, are discovered, distributed and consumed through the Model Context Protocol (MCP). It judges its work against three criteria.

**Criterion 1: Specification.** The goal was a published, Resources-based Skills extension. This criterion has been achieved with SEP-2640, the Skills Extension proposal, which is Final and was merged on September 13, 2026.

**Criterion 2: Implementation.** The group wants SDK and host implementations that pass the applicable conformance scenarios. Skills conformance scenarios were merged on September 11, 2026, in pull request 330 of the `modelcontextprotocol/conformance` repository.

**Criterion 3: Interoperability.** Independent MCP servers and clients should discover and load skills consistently.

**How the criteria differ.** Each one looks at a different object. The first concerns a published document. The second concerns SDKs and hosts, checked against conformance scenarios. The third concerns the behavior of independent servers and clients when they find and load skills.

**Status.** Only the specification criterion is recorded as achieved. Merging the conformance scenarios counts as a completed milestone, but the implementation criterion asks for implementations that pass them, which is a separate matter. With SEP-2640 Final, the group's current work focuses on implementation support, interoperability and evolution of the published extension.